Why does the company-wide list of Claude caps have more rows than the full list for one workspace? A developer of a chess-coaching site suspects a bug in her comparison script.

The difference can be legitimate. When the Claude Rate Limits API lists `/v1/organizations/workspaces/{workspace_id}/rate_limits` with `include_inherited=true`, a rate limit group gets an entry in `data` under two conditions: it applies to the workspace, and it has an organization-level value. A model group, which is a set of models sharing limits, applies when the workspace can access at least one of its models. One accessible model is enough, such as `claude-opus-5-6` in the Claude Opus 5.5 group. A group whose models are all out of the workspace's reach doesn't appear.

Overrides play no part in this test, so a group the workspace never customized is still listed. The call requires Admin API credentials.